Should a `write` call go ahead at once, wait for confirmation, or be sent to the server to be evaluated call by call? Claude Managed Agents (beta) lets you answer separately for each built-in tool, so `write` and `grep` can be treated differently in the same agent. The choice is recorded in the tool's `configs` entry under `permission_policy`. The Java and PHP SDKs call the field `permissionPolicy`, while C# and Go use `PermissionPolicy`.